Amir asked Claude on his iPhone to convert a bread recipe from cups to grams. The loaf is in the oven, the chat is still on his screen, and he has no reason to keep it. His habit is to back out to the chat list and hunt for it there.

Claude for iOS offers a shorter path, because the conversation that is currently open can be deleted in place. Amir taps the "⋯" button in the top right corner, taps "Delete," and then confirms.

On consumer products such as Claude Free and Claude Pro, the conversation is removed from his history immediately and deleted from Anthropic's back-end systems within 30 days. For a chat that isn't open, the other route in Claude for iOS is to touch and hold it in the chat list and tap "Delete."